An insurance-quote engine runs as pods in the Kubernetes namespace `inference` under the service account `worker`. Its cluster runs SPIRE, but these pods have no identity yet, so they have nothing to present for Claude API access through Workload Identity Federation.

The fix is a SPIRE registration entry, which maps runtime selectors to a SPIFFE ID, the workload's identity URI. For a pod, the selectors are typically the namespace and the Kubernetes service account:

```bash
# Replace NODE_UID with the node's UID:
#   kubectl get node <node-name> -o jsonpath='{.metadata.uid}'
spire-server entry create \
  -spiffeID spiffe://prod.example.com/ns/inference/sa/worker \
  -parentID spiffe://prod.example.com/spire/agent/k8s_psat/prod-cluster/NODE_UID \
  -selector k8s:ns:inference \
  -selector k8s:sa:worker
```

The `-spiffeID` value is later used in the `subject_prefix` of Anthropic's federation rule. The `-parentID` here is the auto-generated agent ID of a single node, and cluster-wide registration parents the entry to a node alias.